A security administrator at a home-care agency deployed a retention period for Cowork tasks to every staff computer through Claude Code's managed settings. Then he learned that an Owner of their Claude Enterprise organization also uses server-managed settings, and he wondered whether his number would be the one that counts.

The setting involved is `cleanupPeriodDays`, the number of days Claude Desktop keeps inactive Cowork (local mode) tasks, meaning tasks from Cowork sessions that run on the member's computer, before deleting them under the HIPAA configuration. Claude Desktop reads server-managed settings for this deletion check, and it uses one managed source at a time. Setting the value only on the devices is therefore not enough when server-managed settings are also in use.

His next step is to ask an Owner to set `cleanupPeriodDays` in the server-managed settings too, so that the retention period is present in whichever managed source Claude Desktop uses.